Prosper Global's Nayid Orozco advises humanitarian organizations adopting AI to pick tasks that are high volume or carry a high cognitive load, because value shows up fastest there. Orozco also says to keep a human in the loop for anything that affects a person's safety or dignity, and to invest early in training and shared prompts. The difference between people who love the tool and people who bounce off it, Orozco said, is almost always whether someone showed them how to use it well.